Claude for PowerPoint inputs and outputs are deleted on the backend within 30 days of receipt or generation, except in the cases outlined in Anthropic's privacy article "How long do you store my organization's data?" After deletion, data is cached for a number of hours so that users can access context in recently closed presentations. The add-in does not inherit custom data retention settings that an organization might have set.